A false fail occurs in the model × effort cost walk when a cell that really meets the eval's quality floor scores below it. In this search over Claude model tiers (rows) and effort levels (columns), it is the cheaper of the two errors, since it merely sends the walk one cell right, to higher effort. A re-test rule covers it: any fail inside the noise bar of the floor is run again before the walk steps right on its account.